The CopilotKit finance assistant quickstart (`managed-agents/copilot-kit-ag-ui` in `anthropics/claude-quickstarts`) contributes two things in its own code. It wires the `@ag-ui/claude-managed-agents` adapter into a self-hosted CopilotKit runtime, and it renders the visual tools. The app shows numbers inline as interactive charts: payoff timelines, growth projections, budget breakdowns and scenario comparisons. Logic for translating between Claude Managed Agents and AG-UI sits in the upstream adapter package.